A technical writer, Ingrid, pasted a shell line with colored output from her terminal into a custom command for Claude Code. The paste carried invisible characters along with it. When she ran the command after an update, Claude Code declined to execute the line and showed a message instead.

She had met a check introduced in Claude Code 2.1.290, released on October 5, 2026. Skills and custom commands can include shell commands marked with `!`. That release changed both to refuse a `!` shell command containing raw control characters. Tab and newline are the two exceptions and remain allowed.

The refusal comes with a message that shows where the offending characters are. Ingrid opens her command's text, goes to the positions indicated, removes the raw control characters, and runs the command again. The same rule applies if the `!` line lives in a skill.